The beta header `output-300k-2026-03-24` raises the output ceiling to 300k tokens on the Message Batches API for nine models. Five are Opus models: Claude Opus 5.5, Claude Opus 5, Claude Opus 4.8, Claude Opus 4.7 and Claude Opus 4.6. Three are Sonnet models: Claude Sonnet 5.5, Claude Sonnet 5 and Claude Sonnet 4.6. The ninth is Claude Haiku 5.5. Claude Opus 5.6 does not appear among the supported models.